No fallback model runs on a Claude Messages API request that resumes after the server timeout or after reaching `max_tokens`. Where a fallback does run and text was interrupted, the model taking over begins that text anew and doesn't pick up where it stopped. Both behaviors concern server-side fallback (beta), in which the API reruns a declined request on another model, when it is used with Resumable Messages.